Who tells you which rules govern a non-promptable offering when Claude runs on a cloud platform? Your account team does, and the timing is specific: put the question to them first, and create user profiles only afterward. This order applies when you extend Enterprise Frontier Safeguards (EFS) to end customers, meaning your own customers, and the cloud platforms it covers include Claude Platform on AWS.